**Why an unpinned agent tracks the workspace default request by request**

An agent in Claude Managed Agents with no geography pin does not capture the workspace's default inference geography once and keep it. The default is applied to each model request at the time that request is served, so the current workspace setting decides. To detach an agent from the default, give it a pin, which can only be `"us"` or `"global"`, in the `inference_geo` key of its `model` object:

```json
{"id": "claude-opus-5-6", "inference_geo": "global"}
```